**`rbac_group_order_version`**

`rbac_group_order_version` is an opaque string that versions `rbac_group_order`, the precedence list of RBAC Groups that have Claude Code managed settings. The string changes whenever the order does. A caller who submits a new RBAC Group order sends this value back along with it. The Claude API returns the field from `GET /v1/organizations/claude_code/managed_settings/configuration`, part of the Claude Code Managed Settings API, which is in beta and available to Claude Enterprise organizations only.